**What makes a connector URL valid for an MCP tunnel?**

*New here. I entered just the hostname as my connector URL in Claude Enterprise and got no tools. What does the URL have to contain?*

Two parts need to be right. The subdomain has to match a route, and it has to match in each install of the tunnel. With Docker Compose there is one more place: the name must also appear under `servers` in `config/tunnel-client.yaml`. A request for a name that isn't known never gets as far as the proxy. When the subdomain doesn't match, either fix the URL or add the route.

The second part is what you're missing. The URL must include your MCP server's path, such as `/mcp`, so add that path after the hostname.